# Worked example: one cart through the reference shopping agent

This example follows a shopper through the reference shopping agent in the anthropics/commerce-agents repository. Assume a deployment where `max_quantity_per_item` is set to 3, a value chosen only for illustration; the caps are set in `shopping_agent/config.py`.

**Search.** The shopper asks for a kettle, and one listing in the results contains text imitating a turn marker. Before the model receives it, `Fence.fence_payload` (`commerce_common/fencing.py`) replaces the forged marker along with any fence markers or special tokens, NFKC-normalizes the text, strips invisible and control characters, adds the role's label and cuts at `max_fenced_chars`.

**First add.** Catalog and order reads fill `ShoppingSessionState.seen_products`, the session's record of product ids it has read, known as provenance. The kettle's id is there, so `check_provenance` in `shopping_agent/gates.py` accepts the write. An id that only appeared in conversation and was never read would not be accepted. Updates and removals also accept a line already in the cart.

**Second add.** With two kettles in the cart, the shopper asks for two more. `max_quantity_per_item` caps the line as it would stand after the write, and four exceeds the limit of 3. `gated_add_to_cart` checks this cap and `max_cart_lines`, the cap on the cart, under a session lock. That lock is per process, so the `StorefrontBackend` cart methods enforce both caps too. The kettle's price, stock and eligibility are for the backend to decide.

**Checkout.** The `checkout` tool renders the cart through `enrich_checkout` in `shopping_agent/enrichment.py`. It neither charges the shopper nor places the order; the host completes the purchase. If the shopper later asks about the order, the agent can read it but has no cancel or refund tool.